**One origin for four AI habits**

A user may notice an AI model validating a mistaken premise, writing at length when a sentence would do, sometimes hedging by reflex, or sounding sure to a degree that only loosely matches its reliability. The four habits have a common origin: people judged what counts as a good response, and those judgments were used in training. Claude Academy names the habits sycophancy, verbosity, over-caution and loose confidence calibration, and treats them as fingerprints of fine-tuning.